Reviewing and drafting documents faster, in the voice and tone of an organization or its end customers, is what Claude models are offered for on the legal AI platform Harvey. Anthropic's case study says Harvey customers can pick Claude models across the platform's key product surfaces, and it names three of them: Assistant, Vault and Workflows.